**What does `next(e)` return in a Claude Code `ui.render` hook, and can I wrap it?**

I expected an element tree I could edit, but I got `{ type: 'engine', ref }`.

**Answer:** At sites Claude Code already draws, such as the spinner, `next(e)` returns that reference to Claude Code's drawing, unless a mod that runs after yours returned a tree of its own. You can return the reference as it is, or place it in a `Box` beside your own elements:

```javascript
on('ui.render', { component: 'Spinner' }, async ($, e, next) => {
  const { Box, Text } = $.ui.resolve(e)
  const theirs = await next(e)
  return Box({ flexDirection: 'column', children: [theirs, Text({ children: ['under the spinner'] })] })
})
```

The spinner animates as before, with your text below it. To change what's inside the drawing, pass `next` a copy of the event with different `props`.